# SPIFFE Identities and the Claude API

SPIFFE is the CNCF standard for issuing identity to workloads. Its open-source reference implementation is SPIRE, and several commercial products issue SPIFFE-conformant identities too. Anthropic's Workload Identity Federation (WIF) lets such workloads authenticate to the Claude API. It is not tied to one product: it federates with any SPIFFE implementation that emits OIDC-compatible JWT-SVIDs.

## The SPIFFE ID

Every workload receives a stable identity URI in this form:

```text
spiffe://<trust-domain>/<path>
```

SPIRE issues this identity on demand through the Workload API, packaged as a JWT-SVID. A JWT-SVID is an ordinary signed JSON Web Token (JWT). SPIFFE also has X.509-SVIDs, but WIF does not accept them. Only JWT-SVIDs work for federation with Anthropic.

## Four claims to know

Two claims behave identically in every SPIFFE implementation:

- `sub` holds the workload's SPIFFE ID, as the JWT-SVID spec defines.
- `aud` is supplied by the caller when it fetches the token, as the SPIFFE Workload API requires.

Two more claims are required by Anthropic but are not mandated by the JWT-SVID spec:

- `iss` identifies the issuer. SPIRE takes it from the `jwt_issuer` server setting.
- `iat` is set by SPIRE automatically.

A token can therefore conform to the JWT-SVID spec and still lack what Anthropic requires. Whichever implementation you run, configure it to populate both `iss` and `iat`. For SPIRE, that work comes down to setting `jwt_issuer`.